Hamish administers Claude Enterprise for a construction firm and has set content to be deleted after 60 days. He is drafting a staff note saying that every trace of Claude use disappears on that schedule, and he wants to confirm it first.

The note would be wrong, because data reached through the Compliance API, Claude's record of activity and content, follows its own retention model. The activity feed and remote session transcripts (sessions run on Anthropic's servers rather than on a member's machine) are kept for six years regardless of the custom window. Local session transcripts from Cowork and Claude Code follow the custom window when a finite one is set, so the firm's are kept for 60 days; with no finite window, they would be kept for six years. Hamish rewrites the note to list the two cases separately.